"Draft your ethical commitments" is Part II of the ethics exercise in Claude Academy's AI Fluency for K-12 Educators course. With a chosen ethical tension in mind, such as dependency or bias, educators complete three statements in their own words. The first names decisions they will not delegate to AI, for example final judgment, relational feedback or high-stakes evaluation. The second says when AI is useful, such as helping them or their students practice, explore ideas or get unstuck, without worsening that tension. The third states what they will do when unsure whether an AI use is ethical.